**Q: With three MCP servers on one Claude Managed Agent, how does the platform know which stored token goes to which server? And who renews them?**

Matching is by URL. MCP server credentials live in a vault, which is the credential store for Claude Managed Agents. You can reuse a vault you already have or create one with `vaults.create()`, then call `vaults.credentials.create()` once for each MCP server the agent declares. In your case that means three credentials, and each is paired with the server whose URL it matches.

Renewal is handled for you, because MCP credentials refresh automatically. They are also write-only, so the stored value can't be read back later. Create all three during session setup, before the first test run.